To give everyone on a team the same monthly allowance in a Claude Enterprise organization on usage-based billing, an Owner or Primary Owner sets a group spend limit. Each member's spend is measured against the amount on their own, so the team's total is never what gets compared with it. When the goal is one shared amount that the whole team draws from, the matching control is a pooled group budget instead.